**Q: What goes into the posting calendar that canva-creator builds first, and how far out does it run?**

In Stage 1 of the canva-creator skill, part of Anthropic's small-business plugin, Claude pulls content themes, channels, cadence and hard dates (launches, sales, holidays) from your approved brief. It builds a table with a `Path` column that routes each row to Canva or text-only drafting, and every email row is tagged `Text-only`. The skill's example:

| Date | Channel | Path | Theme | Asset type | Caption/Subject angle |
|---|---|---|---|---|---|
| Jun 2 | Instagram feed | Canva (social) | Linen launch | Square post | "finally, a dress…" |
| Jun 5 | Email | Text-only | Linen launch | Email body | "Linen that actually breathes" |

The calendar is capped at 30 days unless the brief specifies otherwise. Scheduling conflicts, such as two posts on the same day for the same product, are flagged up front.